French-only answers for users who may type in Spanish, English or another language take one instruction in a Python SDK request. Below, the user asks in Spanish, and Claude Opus 5.6 (`claude-opus-5-6`) is instructed to reply in French:

```python
client = anthropic.Anthropic()

message = client.messages.create(
    model="claude-opus-5-6",
    max_tokens=1024,
    system="Always respond in French, regardless of the language the user writes in.",
    messages=[{"role": "user", "content": "¿Dónde está mi pedido?"}],
)

print(message.content)
```

The argument that fixes the language is `system`, the system prompt, which is the most reliable place for an instruction of this kind.